A bucket that is registered but still awaits activation shows as Needs setup in the Claude Console, and the Admin API reports it as `pending_configuration`. An activated bucket that no workspace uses shows as Ready, which is `available` in the API. The remaining two pairs share their names: Active is `active` and Draining is `draining`. The Console labels appear under **Storage destinations** for Enterprise Frontier Safeguards (EFS, beta) customer-owned storage. The API values come from `status.type` on the External Storage, Anthropic's record of your bucket.